# Planning checklist: adopting `anthropic` Python SDK 1.x in a project that still tests Python 3.9

A team that supports Python 3.9 can schedule this upgrade without pressure. The 1.x line of the `anthropic` Python SDK needs Python 3.10 or later, but `pip` running on 3.9 continues to pick the final 0.x release, and the project keeps working until it moves.

**Change A: raise the Python floor.** The floor is the oldest Python version that the project declares or tests. Raising it is the maintainers' decision and deserves a separate, visible change. Check each location:

- [ ] `requires-python = ">=3.9"` raised to 3.10 or later
- [ ] trove classifiers (package metadata listing supported versions) updated
- [ ] the `3.9` entry in the CI matrix changed
- [ ] tox or nox environments for 3.9 updated
- [ ] the `python:3.9` base image replaced with a 3.10+ image

**Change B: move the SDK requirement.**

- [ ] `anthropic` rewritten in the manifest's existing style: `anthropic>=1,<2`, `anthropic~=1.0`, Poetry `^1.0`, or `anthropic==<latest 1.x>`
- [ ] lockfile rebuilt with the project's tool (`uv lock`, `poetry lock`, `pip-compile` or `pipenv lock`)

**Change C: review the `httpx-aiohttp` pin.**

- [ ] find out why `httpx-aiohttp` is pinned
- [ ] remove the pin if its only purpose was making `DefaultAioHttpClient()`, the SDK's aiohttp-backed client, work

That last removal is possible because SDK 1.x carries the aiohttp transport internally. Its `aiohttp` extra, written `anthropic[aiohttp]`, installs just the `aiohttp` package.